**Q: Our team doesn't use git. I assume that rules out running Claude Code sessions in isolated worktrees?**

It doesn't rule them out. In Claude Code, a worktree gives a session its own copy of the files to edit, so parallel sessions don't collide. The standard mechanism is the git worktree, a separate working directory with its own branch. For a version control system other than git, you configure Claude Code hooks that replace the git logic. So the answer for a team on another system is to set up those hooks, which take the place of the git logic behind the worktree feature.